**Which guide goes with which Claude Mythos version?**

*We're testing a couple of Mythos versions. I assumed the newest Fable prompting guide covers them all.*

The pairing goes by version number. Each Claude Mythos model shares a prompting guide with the Claude Fable model of the same version:

| Model | Prompting guide |
| --- | --- |
| Claude Mythos 5.2 | Prompting Claude Fable 5.2 |
| Claude Mythos 5.1 | Prompting Claude Fable 5.1 |
| Claude Mythos 5 | Prompting Claude Fable 5 |

The three guides cover different ground. The Fable 5.2 guide describes differences from earlier models, the Fable 5.1 guide describes differences from Claude Fable 5, and the Fable 5 guide describes differences from Claude Opus 4.8. Read the matching guide first, then the general techniques.